**Q: Two workflows are going at once and thread status events are interleaved on my stream. How do I group them by workflow?**

**A:** Build the mapping when each thread is created. In Claude Managed Agents (beta), the agents in a workflow run work in session threads, and those threads' status events arrive on the session's event stream alongside the run events. Each status event identifies its thread with `session_thread_id` (Java `sessionThreadId`, PHP `sessionThreadID`, C# and Go `SessionThreadID`). A thread belongs to a run when its `session.thread_created` event carried that run's `workflow_run_id`. Record that pairing as the creation events come in, then look up the run for each later status event by its thread ID.